**`thread_unsupported_request` just crashed my app. I'd prefer it carry on with normal requests. Is there a setting in the Claude SDK thread helper?**

There is: `continue_unthreaded`. By default, the helper for message threads (beta, Messages API, server-held conversations) lets two errors reach your code: `thread_unsupported_request`, and `thread_fingerprint_mismatch`, the 400 for changing a fixed field such as `model`. Created with `continue_unthreaded`, it answers `thread_unsupported_request` by sending that turn and every later turn without the `thread` field. In Python (`anthropic` 2.2.0 or later):

```python
thread = client.beta.messages.thread(
    model="claude-opus-5-6",
    max_tokens=16000,
    unsupported_request_behavior="continue_unthreaded",
)
```

TypeScript (1.2.0 or later) writes it as `unsupportedRequestBehavior: "continue_unthreaded"`, and other languages have their own spelling. Keep handling `thread_fingerprint_mismatch` yourself.